**I've run reporting for years with shared folders. What does Rockhopper claim is different about using it through an AI assistant?**

Rockhopper's stated difference is that your AI pulls the right version of a file and its full history automatically. Its Claude marketplace listing sets this against the usual routine of digging through folders and asking around to confirm what is current. According to Rockhopper, Rockhopper MCP ends the tab switching that goes into finding "which version is final" or "who changed this number." The company also says that you stay focused on the work while knowing exactly where every number came from. These claims apply to files enrolled in a Rockhopper workspace.